**`type`, `key`, `hold_key`: the keyboard tools that need approval or disabling**

`type`, `key`, and `hold_key` trigger a constructor check in `BetaAbstractComputerToolset20260801`, the beta computer use class of the Claude Python and TypeScript SDKs. If a subclass implements any of them, construction fails with a configuration error unless you supply a `confirm` callable or disable those tools through `configs`. Overriding `execute` is treated as implementing all three. In Python, with `MyDesktop` as your subclass implementing `type` and `key`, `display` as your desktop wrapper, and `ask_user()` as your own prompt function:

```python
desktop = MyDesktop(
    display,
    confirm=lambda context: ask_user(f'Allow the "{context.member}" tool?'),
)
```